Release manager Lucía keeps a spreadsheet that holds back each update of her team's optional Model Context Protocol (MCP) add-on until a new protocol version appears, such as `2025-06-18`. Fixes sit finished but unshipped.

The wait is unnecessary. Her add-on is an MCP extension, and SEP-2133 (Final, created 2025-01-21) versions extensions separately from the core protocol. Extensions are optional additions to the specification, so nothing requires their versions to be tied to the core's, and separate versions allow more rapid iteration.

Lucía can release on the extension's own schedule. Extensions SHOULD be versioned, though SEP-2133 does not prescribe a versioning approach. One limit remains: a breaking change MUST use a new extension identifier. SEP-2133 also leaves dependencies on specific core protocol versions unspecified. Because it is a historical record, she should check the current MCP specification for authoritative requirements.